The deployment pipeline for a pet-grooming appointment assistant has one credential field, labeled "API key". The developer wants that pipeline to attach External Storage to a Claude workspace and has pasted in a Console Admin API key.

That key is the wrong type. In the Claude Admin API, a workspace's External Storage or human review is set by sending `inference_data_privacy` to `POST /v1/organizations/workspaces` or `POST /v1/organizations/workspaces/{workspace_id}`. A Console Admin API key can't make this request, since it belongs to no user or service account.

The standard credential is a short-lived access token with the `org:admin` scope. For a key-only pipeline, two conditions must both hold: an admin has turned on **Allow API keys to perform sensitive actions** on the Claude Console's Security page, and the key is a personal key or service account key scoped to the organization. While the setting is on, someone who finds a leaked key can perform sensitive actions too.